`retry-after` and `x-should-retry` are the two response headers that steer retries in the Claude SDKs, and each answers a different question. The value of `x-should-retry`, either `true` or `false`, settles whether another attempt is made. The value of `retry-after` settles how long the SDK waits first. Applications that reach the Claude API without an SDK should follow both headers in their own code, and add backoff and a retry limit.